# Runbook: from creation to cleanup in Claude Managed Agents (Python SDK)

All calls use `client.beta`, where `client` is an `Anthropic()` instance.

1. **Decide on geography when defining the agent.** If compliance calls for model requests to be served from a specific geography, do not depend on the workspace default. Pass `model={"id": "claude-sonnet-5-5", "inference_geo": "us"}` to `client.beta.agents.create`. The value may be `"us"` or `"global"`, within the limits of the workspace's `allowed_inference_geos`.

2. **Create the environment and the session.** A vault holds one end user's credentials, such as a token for an MCP server that the agent lists. Naming it in `vault_ids` runs the session with that credential.

```python
env = client.beta.environments.create(
    name="cookbook-operate-env",
    config={"type": "cloud", "networking": {"type": "unrestricted"}},
)
session = client.beta.sessions.create(
    environment_id=env.id,
    agent={"type": "agent", "id": agent.id, "version": agent.version},
    vault_ids=[vault.id],
    title="Operate demo",
)
```

3. **Handle a one-off geography at the session.** `agent_with_overrides` on `sessions.create` moves just that session to a different allowed geography, so the agent that other sessions share needs no edit.

4. **Take stock of what has accumulated.** List, retrieve, update and archive are available on agents, environments, sessions, vaults and credentials alike, while only some of them offer delete. `client.beta.agents.list(limit=5)` returns agents in `.data`, and `client.beta.agents.retrieve(agent.id)` exposes fields including `name` and `version`.

5. **Retire resources, normally by archiving.** Archiving shuts down any live container and frees workspace quota, yet the record stays available for audit and retrieval. Deleting erases the record, so reserve it for cases like test cleanup. Once the session is idle:

```python
client.beta.sessions.archive(session.id)
client.beta.environments.archive(env.id)
client.beta.agents.archive(agent.id)
```